**Project-only totals versus totals that include tagged chats: how do I pick, and how different are the results?**

The Usage and Cost Analytics API offers both. A report by project tag counts only project tags. A report with chat and session tags, in beta for eligible Claude Enterprise organizations, also counts tagged chats and sessions outside projects.

Suppose a project with `cost_code` set to `CC-4410` costs $200 USD, and a chat outside that project carries the same tag and costs $50 USD. The report by project tag gives `CC-4410` $200 USD and lists the rest with no value. The report with chat and session tags gives `CC-4410` $250 USD. Pick the first when you want to count project tags alone, and the second when tagged work outside projects should count too.